# Worked example: two developers start their first SSH remote sessions

Mara and Tomas work at different companies. Both run Claude Desktop on third-party (3P) 20.12914.0 or later and connect to allowlisted Linux hosts, where Claude Code signs in with credentials kept on the host.

**Mara's configuration uses AWS sign-in (IAM Identity Center).** In a terminal on the host, she checks that AWS CLI is 2.22 or later and runs `aws configure sso --use-device-code`. She types the company's start URL and SSO region, and names the profile `mara-dev`. Any name works in `~/.aws/config`, provided the profile is for the AWS account and role in the configuration. Had the configured kind been an AWS profile, the host's profile would need the same name.

**Tomas's configuration uses gcloud sign-in.** On his host he runs `gcloud auth application-default login --no-launch-browser`. The same command serves an in-app Google sign-in that isn't passed to the host. With a Google credentials file as the configured kind, he would instead need the file at the same place below his home directory as on his device.

**Both then pick their host in Code.** Claude Desktop connects through the device's OpenSSH client or its built-in SSH client and applies the matching entry from the device's `~/.ssh/config`. Mara's host asks for a one-time code, and she enters it in the app. A remote server and the Claude Code engine are placed under `~/.claude/remote/` in each SSH user's home directory.

Later, a permission prompt appears in Tomas's Claude Desktop, and the engine waits on the host until he answers. When Mara's laptop disconnects, her engine can continue running on the host.